# Two handoffs on Docker Compose: a new encryption key and a new migration role in self-hosted Claude Managed Agents

Both jobs below apply only when a self-hosted Claude Managed Agents server uses `store.backend: postgres`.

## Handing over from an old key to a new one

The server encrypts the credentials that it stores in the database with `CMA_STORE__CREDENTIALS_ENCRYPTION_KEY`, a base64 value of 32 random bytes. The Docker Compose install sets it, as does the Kubernetes install. Losing or overwriting your only copy means losing the credentials that it encrypted.

During a rotation, earlier keys belong in `CMA_STORE__CREDENTIALS_ENCRYPTION_KEYS_RETIRING`, which lets the server still decrypt with them. That setting needs the current key alongside it. Neither may appear in `compose.config.yaml`: both are environment only, and the server doesn't start if one is in the file.

The container receives only the variables in the `environment:` list of the `cma-server` service. Make sure the name is in that list in `docker-compose.yml`, set the value in `.env`, and run:

```bash
docker compose up -d
```

A restart doesn't reread `.env`.

Dropping encryption isn't an alternative here. `store.allow_unencrypted_credentials` (default `false`) lets some servers start without a key and keep credentials in plain text, but Docker Compose deployments always need the key.

## Handing migrations to a different role

If one database role runs the server's `migrate` command and another serves traffic, name the serving role:

```yaml
store:
  backend: postgres
  migrate_grant_to: cma_runtime
```

Every migration then grants `cma_runtime` the privileges that it needs. The setting has no default. A Kubernetes deployment would set the Helm chart's `migrate.grantTo` in its place.